`session.start` is a Claude Code event that the mod test kit (`claude-code/testing`, run with `claude plugin test`) never fires automatically. Every test begins with a fresh load of the mod's module and no hook called yet, which leaves module-level variables at their initial values. When the hook under test relies on something the mod's `session.start` hook sets up, the test must fire that event itself, through `$.session.start`, before exercising the hook.